**Q: Am I right that if a reviewer strikes a call in an html-plan tree, everything nested under it goes too?**

Yes. In the `doc-calls` block of html-plan, a plugin in Anthropic's claude-plugins-community repository, a struck row takes its subtree with it, and the reader's response lists it. The reader can strike or comment on any marked row; the two buttons appear on hover, or after a tap.

Two additions give the reader more to work with. The `files` attribute adds a pane of the files touched, and `<template for="symbol">…</template>` hangs any block off a row. The html-plan skill also says to keep one tree under about 15 rows in a plan.